**One turn got cut off halfway. Restart the agent?**

*Tool runner, Claude API. A long turn was truncated. Also, how do I cap total rounds?*

A restart isn't needed. The Claude SDK tool runner (beta) permits per-turn retries and parameter changes, so raise `max_tokens` and re-run only the turn that was truncated.

For the cap, set `max_iterations`, which bounds the whole loop. The two settings address separate problems: a higher `max_tokens` fixes a cut-off turn, while `max_iterations` limits how long the cycle of API calls and tool executions goes on. Ruby has one caveat. Turns that you take over with `runner.feed_messages(...)` aren't counted by `max_iterations`, so count those yourself.